**Where the project and workspace go on Google Cloud**

Sanjay is a platform engineer at a media company that uses Claude on Google Cloud (Anthropic managed). He has to upload new files for a captioning skill and is unsure where to state his project and workspace and how to authenticate.

For the beta Create Skill Version method on this platform, both values are part of the URL, whose location segment is `global`. The Bearer token is an access token printed by gcloud:

```bash
curl https://claude.googleapis.com/v1/projects/$ANTHROPIC_GOOGLE_CLOUD_PROJECT/locations/global/workspaces/$ANTHROPIC_GOOGLE_CLOUD_WORKSPACE_ID/invoke/v1/skills/$SKILL_ID/versions \
    -H 'Content-Type: multipart/form-data' \
    -H 'anthropic-version: 2026-10-21' \
    -H "Authorization: Bearer $(gcloud auth application-default print-access-token)" \
    -F 'files[]=@/path/to/file'
```

After `invoke` comes the method's usual path, `/v1/skills/$SKILL_ID/versions`. Sanjay sends the files as multipart form-data in `files[]`; they must all be in one top-level directory with SKILL.md at its root.